**"Fraud Review Agent with MongoDB Atlas and Claude Managed Agents"**

Dated June 2026 and written by Mohammad Daoud Farooqi, this Claude Cookbook recipe gives MongoDB Atlas three jobs for a Claude Managed Agent: retrieval engine, graph store and system of record. It shows three credential-safe ways to connect the agent to Atlas. The example is a human-in-the-loop fraud-review agent, meaning a person takes part in the review. That agent records its decisions and an append-only audit trail in the same Atlas cluster.